**Q: What does titling-compare hand back? Does it rank the problems and tell me how to fix them?**

The titling-compare subagent in Anthropic's Claude for Financial Advisors plugin, called by the estate-and-tax-brief skill, returns three things: the comparison table, mismatches assigned to High, Medium or Low tiers, and the intended items with no matching account at all. That last group is how an unfunded trust shows up.

It categorizes but doesn't order items within a tier. Ranking by dollar size and consequence happens afterward, in Step 6 of the skill. On fixes, the answer is no: the subagent never suggests one and never states that a mismatch is legally deficient, which is the same boundary the skill itself has.